**People in my lab keep talking about giving Claude "skills." What is that, in plain terms?**

A skill is a set of written instructions that Claude opens when a job matches it. Suppose you have rules for tightening up wordy paragraphs. You can have those rules saved as a skill, set up so that Claude follows them when you say "edit for clarity." Later, in a new chat, you paste a paragraph, ask Claude to edit it for clarity, and the skill supplies the rules. Because a skill consists of written instructions, you can ask Claude to show them to you and then give feedback to improve them.